**What span name groups one job's tool calls?**

*Experienced with OpenTelemetry, new to Claude Managed Agents. For a self-hosted sandbox, which component produces the tool spans, and what do I filter on?*

Filter on `anthropic.environment.work`. The SDK environment worker (`EnvironmentWorker`, in Python, TypeScript and Go) creates one span with that name per work item and places the item's tool spans beneath it. The worker emits them from its own process. The API emits no tool spans for tools that run in your sandbox, so don't wait for them to arrive from Anthropic's side. Spans appear once a tracer provider is registered in the worker's process and the sandbox can reach your tracing backend.